Priya, a data scientist, opens an SSH remote session in Claude Desktop to work on her team's GPU server, a machine she has never used with Claude before. The connection itself succeeds, but a card appears that reads `Couldn't start Claude Code on <host>`, with her server's name filled in. She wonders whether to file a ticket.

The card may already hold the answer. In an SSH remote session, Claude Code on the host needs an inference credential that works there. In Claude Desktop 20.12914.0 or later, when the host has no AWS or Google sign-in that fits, this card names the command to run on the host, or says where to put the Google credentials file. Priya reads the card, does what it names on the server, and then selects **Try again** in Claude Desktop.